A Cowork project that shows up in the list without the user creating it, or that stops receiving the organization's updates after an edit, is behaving as a ready-made project does. Organizations running Claude Desktop with their own model provider can supply these. Renaming the copy, rewriting its description or editing its instructions cuts it off from changes the organization makes afterward. The user is also free to archive the copy or delete it, but once deleted it will not return.